# Migration Steps: From a String System Prompt to a Cache-Marked Block

These steps convert a Claude API call in Python from an uncached system prompt to manual cache control. Prompt caching lowers the cost of large context that is sent repeatedly, and the manual form means writing `cache_control` on particular content blocks rather than passing it as a top-level parameter. Automatic caching through the top-level parameter is the recommended default, so take this route when you need to decide exactly which block is marked.

**Starting point.** The system prompt is a string, which offers no place to attach a marker:

```python
system="You are an expert on this large document..."
```

**Step 1: change the shape.** Make `system` a list containing a text block, with the old string as its `text` value.

**Step 2: add the marker.** Put `"cache_control": {"type": "ephemeral"}` inside that block, as a sibling of `type` and `text`:

```python
import anthropic

client = anthropic.Anthropic()

response = client.messages.create(
    model="claude-opus-5-6",
    max_tokens=16000,
    system=[{
        "type": "text",
        "text": "You are an expert on this large document...",
        "cache_control": {"type": "ephemeral"},
    }],
    messages=[{"role": "user", "content": "Summarize the key points"}],
)
```

**Step 3: choose the lifetime.** The TTL (time-to-live) of the entry above is 5 minutes, because that is the default when no `ttl` is given. For an entry that lasts 1 hour, extend the marker on the block:

```python
"cache_control": {"type": "ephemeral", "ttl": "1h"}
```

**Step 4: confirm.** Send the same request twice and print `response.usage.cache_read_input_tokens`, the count of tokens served from the cache. A value that stays at zero across repeated requests with an identical prefix points to something changing silently, such as `datetime.now()` or a UUID in the system prompt.